**About 20,820 tokens sent, 19,000 counted**

A client running a sample tool loop on the Claude API transmits roughly 20 input tokens, then 7,800, then 13,000, or about 20,820 overall. The allowance of 100,000 tokens falls by only 19,000. Repeats add nothing to the count: three copies of the user's opening message and two copies of the first assistant message are each charged a single time. The allowance here is `task_budget` with `total: 100000`, an advisory budget for one agentic turn. Supported models include `claude-sonnet-5-6`, and the beta header is `task-budgets-2026-03-13`.